**Removing a Skill that still has versions**

Before 2026-08-27, a developer using the beta Skills namespace of the Anthropic TypeScript SDK could not delete a Skill while even one of its versions remained, because the request was refused. Release 0.122.0 ended that refusal: a single call took away the Skill and every version under it. Code that typed the result as `SkillDeleteResponse` had to switch to the new name, `BetaDeletedSkill`. The method with this changed behavior was `client.beta.skills.delete()`.